`/getIssues` is one of the commands in the Sentry plugin for Claude Code, a plugin that brings Sentry error monitoring and debugging into Claude Code. Running it retrieves recent issues from a specific project, and the name of that project is supplied after the command in place of `[projectName]`:

```
/getIssues [projectName]
```